Claude Sonnet 5.6 is the recommended destination for most Messages API workloads that ran without thinking on an earlier model. Coding, agents, documents and classifiers all carry the same advice: move to the new model. Chat and support are handled differently. For those, the recommendation is to test before switching, because thinking can't be disabled on Claude Sonnet 5.6 and replies can begin later than they did before.